On most occasions a Fable limit reset from the Claude Fable 5.2 launch offers is described as doing two things: returning weekly usage spent on Fable models and refilling the five-hour window if the account has one. When there is no five-hour limit, only the weekly effect remains, and usage of non-Fable Claude models on that weekly limit stays as it was. This is the situation for verified Ultra accounts, which have no five-hour limit for a reset to refill.